"Which parts of our prototype survive the move?" asks the lead developer of a warehouse-inventory assistant. The prototype, built on the Claude API, loads packaged instructions for producing stock reports, links Claude to an outside tool server, and has Claude call tools from code. Production is meant to run on Claude in Amazon Bedrock.

Those three pieces correspond to Agent Skills, the MCP connector and programmatic tool calling. All three count as agent infrastructure, and none is available on the `bedrock-mantle` endpoint.

Tool use itself is supported on `bedrock-mantle`, so the assistant can still give Claude tools through the Messages API, but it must do so without these three features. The restriction describes `bedrock-mantle` only. Claude Managed Agents on Amazon Bedrock has a separate endpoint with its own list of differences.